**`user_actor` objects: `actor` and `resolved_by`**

`actor` and `resolved_by` are two objects on a spend limit increase request in the example response of the Claude API's `GET /v1/organizations/spend_limit_increase_requests`. Both have `type` set to `"user_actor"` and both contain `deleted`, `email_address`, `name` and `user_id`, where `user_id` is a `user_...` ID. Each one looks like this:

```json
{
  "deleted": true,
  "email_address": "email_address",
  "name": "name",
  "type": "user_actor",
  "user_id": "user_01WxYzAbCdEfGhJkMnPqRsTu"
}
```